**I'm new to the Claude Agent SDK and want my agent to work with GitHub and Slack. Do I have to write all those functions myself as custom tools?**

No. Writing custom tools is one option, and connecting to an external MCP server is the alternative. A Claude Agent SDK application can connect to external MCP servers, such as filesystem, GitHub or Slack servers, instead of building its own.

Custom tools are functions that you define with `@tool` in Python or `tool()` in TypeScript and wrap in the SDK's in-process MCP server. They let you give Claude your own databases, APIs or domain-specific logic. For GitHub and Slack, you can skip that work and connect your application to external MCP servers for those services.